**One key for everyone, or cloud sign-in?**

Oluwaseun is rolling out Claude in Excel and PowerPoint to a sales department. His draft plan issues a single key centrally, and he pictures that key staying in one place under his control.

Claude for M365 treats the two kinds of credential differently. When a deployment signs in to a cloud provider, the credential is obtained on the user's device and used from that same device. A gateway token or API key that an administrator issues centrally works another way: it is distributed to every user's device.

Oluwaseun's key would therefore exist on each salesperson's machine, where the add-in stores credentials without encrypting them. If he keeps the central key, he should handle it as he would any other shared secret.